**Choosing a step in Claude Academy's "claude-for-work" collection**

Claude Academy has a collection named "claude-for-work", located at academy.claude.com/collections/claude-for-work. Two of its steps are "Set up your everyday tools" and "Hand off a whole task". Each step offers a choice and asks the learner to pick one option. The guide below matches a learner's goal to a step.

| What the learner wants | Step | What to pick |
|---|---|---|
| To work in a spreadsheet with Claude | Set up your everyday tools | The spreadsheet option |
| To make a slide deck | Set up your everyday tools | The slide deck option |
| To give Claude an entire task | Hand off a whole task | One of the step's options, tried on something real |

A person whose interest is spreadsheets and a person whose interest is slide decks go to the same step, since "Set up your everyday tools" holds both choices. The step asks for one of the two, so a learner who chooses the spreadsheet is not also asked to make a deck.

Someone who wants to pass along a complete piece of work should look at "Hand off a whole task". Its instruction is to try it on something real, again by selecting a single option.